A museum's digital team is prototyping audio-guide scripts and wants one minimal Python call to Claude Sonnet 5.6 that the Messages API accepts and that prints only the words for the narrator.

```python
client = anthropic.Anthropic()

response = client.messages.create(
    model="claude-sonnet-5-6",
    max_tokens=4096,
    messages=[{"role": "user", "content": "Write a one-minute script about a Roman oil lamp"}],
    output_config={"effort": "medium"},
)

print(f"Stop reason: {response.stop_reason}")
for block in response.content:
    if block.type == "text":
        print(block.text)
```

The request is valid because it omits `thinking` and the sampling parameters and ends on a user turn. The `effort` value controls how much the model thinks. The loop tests `block.type` because any Claude Sonnet 5.6 response can start with `thinking` blocks, which breaks code that reads `content[0].text`. Printing `response.stop_reason` reveals a response that stopped at `max_tokens`, a limit that thinking counts toward.